# Memo to a new platform engineer: the manual step in our EFS storage script

Welcome to the team. You'll maintain the script that sets up customer-owned storage for Enterprise Frontier Safeguards (EFS), the beta Claude Platform feature that keeps Sealed Safety Data in our own Amazon S3 bucket. The script uses the Admin API to register, check and attach the bucket, but one step happens in the Claude Console.

That step is getting the setup file and its commands, which the Console fills in with our values. After the bucket is registered, an Organization Admin does this:

1. Opens the Data retention page at platform.claude.com/data-controls/retention.
2. Selects **Organization** at the top.
3. Clicks **Finish setup** beside the registered bucket.
4. Stops at **Create in AWS**.

A team working purely in the Console reaches the same step by opening the **Connect storage** dialog and entering the bucket's details.

Save the file and the commands right away. The Console stops showing them after **Test setup**, its check of the AWS resources, has passed. When a colleague runs the file in AWS, send them both pieces and click **Test setup** once they report that they're done.

From **Create in AWS** there are three routes: a CloudFormation stack, a Terraform file, or our own tooling built from the CloudFormation template. Creating the resources some other way is permitted, provided the result matches the file.

Whichever route you take, create everything in the AWS region that was entered in the dialog. The file's header may name a different region, and that name doesn't change where the resources belong.